# How the Baton plugin keeps work alive between Claude Code sessions

Baton is a plugin in the Claude marketplace that offers persistent memory for long-running work. Its purpose, as its listing puts it, is that "tasks, decisions and next steps survive between Claude Code sessions."

The basic unit in Baton is the task, and every task is a folder that contains a logbook. Four local hooks keep the work in that shape. A hook is a piece of the plugin that runs at a particular moment in a session. Baton's four are:

- **SessionStart**, which runs when a session starts
- **UserPromptSubmit**, which runs when a prompt is submitted
- **Stop**, which runs when Claude finishes responding
- **PostToolBatch**

With the hooks in place, a session behaves differently in three visible ways. It opens on the board, a view of what is whose move. If a turn leaves the current session's work unrecorded, that turn is handed back. And when a message names a task, the record of that task is brought up.

These behaviours come from the hooks, so the place where Baton is used matters. The plugin runs in Claude Code, which covers the terminal, the IDE and the Code tab of the desktop app. A claude.ai chat is different: there, the hooks do not load.